**Q: Our team is drowning in attachments. Someone drafts a doc with Claude, downloads it, emails it around, three people edit their own copies, and it all comes back to me. Is there a better way inside Claude itself?**

There is: share the doc as an artifact, which is a document or other piece of work that Claude creates from a chat. A shared artifact lets the team work on the same doc together, right in Claude, and everyone sees each other's comments and changes as they happen. That replaces the cycle of downloading, sharing, editing, and sending the file back. What you can make and share depends on your Claude plan, so confirm what yours includes.